**Q: In PHP, is it safe to peek at the tool runner's settings during the loop, or will that mess with the conversation?**

Peek with `getParams()`, which is the reader on the PHP SDK's tool runner (beta). The two methods that modify state are `setMessagesParams()` and `pushMessages()`.

```php
foreach ($runner as $message) {
    $current = $runner->getParams()['maxTokens'];
    echo "Budget: {$current}\n";
}
```

Normally the runner appends the assistant message and tool results after each tool-call turn. Once you call either setter inside `foreach ($runner as $message)`, it skips that automatic append, and the conversation continues from the state that you set. If the turn should remain in the history, append the assistant message and a tool result yourself. Call the setters only under a condition, so that the loop can still end when no tool calls remain.